A plugin skill in Claude Cowork, such as /pipeline-review from the Sales plugin, is a starting point. You can customize it with your own practices and expertise, or save the work you've done as a skill of your own. After a few minutes of conversation it runs with your standards from then on. A prompt that covers both options is:

```
Make what we've done in this task so far into a skill, or edit the /pipeline-review skill with my feedback.
```